Two brand documents may contradict each other, a guideline may be missing, or what a company says about its brand may differ from what it does. Where such ambiguity can't be settled automatically, the team receives an item to discuss with the agent's recommendation attached, and can "confirm or override" it instead of being stuck. In Tribe AI's Brand Voice plugin for Claude Cowork, these items are called open questions.